# Two `view` settings compared in `anthropic_beta_bedrock_memory`

The Anthropic Terraform provider, which is in public beta, has a data source named `anthropic_beta_bedrock_memory` for reading a memory, a text document at a path in a memory store. A setting called `view` appears twice in its schema: as a top-level argument, and as one of the three optional fields of the nested `find_one_by` attribute, next to `depth` and `path_prefix`.

| | Top-level `view` | `view` in `find_one_by` |
|---|---|---|
| Accepted values | "basic", "full" | "basic", "full" |
| Controls | Whether a `memory` or `memory_version` in the response includes its `content` | Whether each memory in the response includes `content` |
| Default | `full` on retrieve operations; `basic` on list, create and update operations | `basic` |
| Limit with `full` | List operations return at most 20 items per page | A page holds at most 20 items |

The attribute at stake is the read-only `content`, the memory's UTF-8 text. It can be as large as 100 kB, or 102,400 bytes, and a response that uses `view=basic` sets it to `null`.

Two related attributes do not depend on `view` at all. One is `content_size_bytes`, a Number giving the size of the content in UTF-8 bytes, and the other is the digest `content_sha256`. Both are set under `basic` as well as `full`, so a configuration can detect that a memory changed without fetching its text.